The two text fields of a tool definition are written differently in the Anthropic Go SDK: the name is a bare Go string, while the description passes through `anthropic.String`. A third field takes the input schema, an `anthropic.ToolInputSchemaParam` with `Properties` and `Required`, shown here as `schema`. The struct with these fields is `anthropic.ToolParam`. To reach the Claude API through the `Tools` field, a pointer to it goes in the `OfTool` field of `anthropic.ToolUnionParam`.

```go
toolParam := anthropic.ToolParam{
	Name:        "get_weather",
	Description: anthropic.String("Returns the current weather for a city."),
	InputSchema: schema,
}
tools := []anthropic.ToolUnionParam{{OfTool: &toolParam}}
```